Forty-nine hours, or 176400 seconds, is the upper end of the lifetime limit that an Anthropic federation issuer can place on JWT assertions; the lower end is 1 second. The limit is measured between the `iat` and `exp` claims, so both must be present, and an assertion without `iat` gets rejected. The Anthropic Terraform provider exposes each issuer's value through `max_jwt_lifetime_seconds` on the `anthropic_federation_issuer` data source.

```hcl
output "jwt_lifetime_limit" {
  value = data.anthropic_federation_issuer.idp.max_jwt_lifetime_seconds
}
```